Underwriting by AIG Assist, the tool that AIG built on Claude in collaboration with Anthropic, was deployed in AIG's Lexington Middle Market Property business, one of the company's largest businesses in North America. There, according to Anthropic's case study on AIG, it enabled underwriters to review over 30% more submissions and to quote them 55% faster. Those figures are as of March 31, 2026.